Global routing on Claude Platform lets inference run in any available geography for better performance and availability. A workspace migrated from the legacy US-only opt-out starts with only `"us"` allowed. If its data residency requirements have changed, two edits turn global routing on: include `"global"` in the allowed geos and make it the default. In the Claude Console, these are the **Allowed** and **Default** menus under **Inference geo** on the Data residency page. In an Admin API Update Workspace request, both fields go inside `data_residency`:

```json
{
  "data_residency": {
    "allowed_inference_geos": ["us", "global"],
    "default_inference_geo": "global"
  }
}
```